`ZoomVideoSDKBot` is the sample executable that the Zoom plugin's video-sdk/linux skill builds with the Zoom Video SDK for Linux. The build runs `cmake -B build` and then `make` inside the build directory. The bot is launched from the bin directory, after the SDK library folder, `../src/lib/zoom_video_sdk`, has been appended to the `LD_LIBRARY_PATH` environment variable.

```bash
cmake -B build
cd build && make

# Run from bin directory
cd bin
export LD_LIBRARY_PATH=$LD_LIBRARY_PATH:../src/lib/zoom_video_sdk
./ZoomVideoSDKBot
```